**Q: My scheduled review in Claude Code Desktop picked up half-finished edits I hadn't committed. I thought each run got a clean copy?**

Not by default. A local scheduled task runs against whatever state your working directory is in at that moment, and that includes uncommitted changes.

To separate runs from your work in progress, give each run its own isolated Git worktree, a separate working copy of the repository. You set this after the task is created: open the task's **Edit** form and select **Worktree**.

The **Worktree** checkbox is available only when the task's folder is a Git repository, so a task pointed at a plain folder can't use it.